`SELF_HOSTED_AGENT_PROXY_LISTEN_ADDR` and `SELF_HOSTED_AGENT_PROXY_HEALTH_ADDR` set the addresses of the two listeners in Claude Code's self-hosted Agent Proxy. The first, `:8080` by default, is the listener, where runners and sessions connect as they would to an HTTPS proxy. The second, `:8081` by default, is the health listener and must use another port than the listener. The health listener speaks plain HTTP. It is best kept on `127.0.0.1`, or made reachable only from your monitoring, probes, and load balancer health checks.